On launch morning, an exam-prep service switches all of its practice-essay feedback to `speed: "fast"` on Claude Opus 5.5 at once. Some requests come back with `429` errors, yet the `anthropic-fast-output-tokens-remaining` and `anthropic-fast-input-tokens-remaining` response headers show tokens still left. The developer suspects a bug.

Ramp limits can explain this. Fast mode, the premium-priced Claude Platform option for up to 2.5x higher output tokens per second, has its own ramp limits in addition to its dedicated rate limit. After a sharp increase in fast mode usage, requests can return a `429` error even while the organization is under its fast mode rate limit. A sudden switch of all traffic is that kind of increase. The service's error handling and alerts should therefore not treat every fast mode `429` as proof that the per-minute token limit was used up.